# Worked Example: Reading `APIStatusError` Around a Claude API Stream in Python

A command-line tool streams a reply through the Claude API Python SDK (latest version). It should print a short notice when the API reports an overload, and record full details for anything else before letting the exception continue.

```python
client = anthropic.Anthropic()

try:
    with client.messages.stream(
        model="claude-opus-5-6",
        max_tokens=1024,
        messages=[{"role": "user", "content": "Hello, Claude"}],
    ) as stream:
        for text in stream.text_stream:
            print(text, end="", flush=True)
except anthropic.APIStatusError as e:
    if e.type == "overloaded_error":
        print("\nOverloaded:", e.api_message)
    else:
        print(e.status_code, e.type, e.api_message)
        print(e.error_code, e.details, e.request_id)
        raise
```

The `try` encloses both the `with` block and the loop over `stream.text_stream`. An error that the API sends after streaming starts is called an error event, and Python code receives every such event as `anthropic.APIStatusError`.

Six attributes describe the exception:

- `status_code` is the HTTP status.
- `type` mirrors `error.type`.
- `api_message` mirrors `error.message`.
- `error_code` holds `error.details.error_code` when one exists.
- `details` holds `error.details` when present.
- `request_id` is the request's ID.

The condition tests `type` because the status says little about an error event: it is the 200 that the stream began with, or it is missing. A value like `overloaded_error` in `type` names the kind of problem. The `raise` in the `else` branch passes along every type the tool does not handle.

The same `except` branch also sees error responses that arrive before the stream starts, since those are the SDK's ordinary errors and this example has no narrower branch ahead of it.